Marcus runs developer tooling for an agency whose house rules on style and testing are specific to each project. He wants his plugin's automated helpers to follow those rules and wonders how to connect the two. The `code-quality` example plugin in the plugin-structure skill (plugin-dev plugin for Claude Code, anthropics/claude-plugins-official) pairs each agent with a skill, a folder under `skills/` built around a `SKILL.md` file. Each agent file states its pairing in a short section. In `agents/code-reviewer.md` it reads:

```markdown
## Integration with Skills

Automatically loads `code-standards` skill for project-specific guidelines.
```

The file `agents/test-generator.md` says, under the same heading, that it automatically loads the `testing-patterns` skill for project-specific test conventions. Following the example, Marcus keeps project rules in skills and names the matching skill in an "Integration with Skills" section of each agent file.